Tool-result clearing (`clear_tool_uses_20250919` in the Claude API, beta `context-management-2025-06-27`) replaces old tool results with placeholders on the assumption that they can be fetched again. What a re-fetch costs depends on the tool. Re-reading a local file is nearly free, while re-calling a rate-limited or slow API is not. A run with clearing enabled may also make more tool calls than the same run without it, because some results are cleared before the agent has finished with them.